The text a user enters and the material a user uploads while creating a report are governed, so they fall under a Claude Enterprise organization's Inference hooks, which consult its AI security server. The model calls that Anthropic then makes to build the report are outside the hook, and the organization sees their results without the transcripts. This division holds for smart reports.